**Q: Am I right that the Rillet plugin for Claude goes beyond creating and deleting things? I'd like it to change an existing contract or use up a credit from a vendor.**

You are right, and the plugin's Claude marketplace listing shows a tool for each of those jobs. `amend_a_contract` is for amending a contract, and `apply_vendor_credit` is for applying a vendor credit. They appear in addition to the create and delete tools of the Rillet plugin, which connects Claude to your Rillet general ledger. For contracts, the listing therefore has `amend_a_contract` next to `create_a_contract` and `delete_a_contract`. For vendor credits, creating one and applying one are separate tools: `create_a_vendor_credit` and `apply_vendor_credit`.